**Q: Every single call through our authorization server connection in Claude Tag fails with "request blocked: this credential's allowed hosts include its own token endpoint; an admin must remove the token endpoint's host from the allowed hosts". Even harmless GETs. Why all of them?**

In Claude Tag's federated agent access, this HTTP 403 means two things are both true of the connection. Its allowed hosts cover the host of the token endpoint, where your server issues access tokens, and it lists no allowed API paths. A wildcard can cause the overlap: `*.example.com` covers `auth.example.com`, for example. The access token your server returns must never be sent back to the server that issued it, so every request with this connection is refused until an admin fixes the configuration.